**`ComponentContext` in the email agent demo**

`ComponentContext` is the TypeScript interface through which components reach backend operations, via lifecycle hooks and only if needed, in the UI state and components design of the claude-agent-sdk-demos email agent. It lets a component read and write UI state (persistent structured data), trigger actions, send notifications and write logs.

```typescript
interface ComponentContext {
  uiState: {
    get<T>(stateId: string): Promise<T | null>;
    set<T>(stateId: string, data: T): Promise<void>;
  };
  triggerAction(templateId: string, params: Record<string, unknown>): Promise<ActionResult>;
  notify(message: string, type?: 'info' | 'success' | 'warning' | 'error'): void;
  log(message: string, data?: Record<string, unknown>): void;
}
```